The Claude Opus 5.6 migration checklist lists the changes that Messages API code needs before it calls `claude-opus-5-6`. It supports ten starting models: Claude Opus 5.5, 5, 4.8, 4.7, 4.6, 4.5, and 4.1, plus Claude Sonnet 5.6, 5.5, and 5. The steps depend on which model you are leaving. Updating the model ID, for example, applies to all ten, while removing prefilled assistant turns is listed only for Claude Opus 4.5 and 4.1.